**I like the `auto` mode for tool search, but 10% of the context window is more than I want to spend on tool definitions. Can I change that number? And does a higher number mean it kicks in earlier?**

You can change it, and the direction is the opposite of your guess. In the Claude Agent SDK, `ENABLE_TOOL_SEARCH=auto:N` behaves like `auto` but with your own percentage in place of 10%. Tool definitions load upfront until the ones that can be deferred reach N percent of the model's context window, and tool search, which loads them on demand, then activates. With `auto:5`, that happens at 5% of the context window. Lower values activate tool search sooner, so choose a number below 10 for what you want.